**Q: I dumped Zoom Video SDK frames to video.yuv. FFplay should detect the format by itself, right?**

No. Raw YUV files captured from the Zoom Video SDK have no headers, so nothing in the file states its dimensions or pixel layout. You have to specify the format explicitly when you play it. The Windows raw capture example in the partner-built Zoom plugin (anthropics/knowledge-work-plugins) gives this command for a 1280×720 capture:

```cmd
ffplay -video_size 1280x720 -pixel_format yuv420p -f rawvideo video.yuv
```

Here `-video_size` supplies the frame dimensions, `-pixel_format yuv420p` names the I420 planar layout, and `-f rawvideo` declares that the input has no container. The dimensions must match the frames you captured.